# Kickoffs and deployments in Claude Managed Agents

Claude Managed Agents is a hosted service in which Anthropic runs the agent loop, and each run of an agent is called a session. The work in a session begins with a kickoff event, and two kinds exist. A developer picks one of them for a given session and never sends both.

The first kind is `user.define_outcome`, accompanied by a rubric. A rubric is a set of explicit criteria that can each be graded independently, such as "a CSV with a numeric `price` column per SKU". This kickoff is the default whenever the job yields one deliverable: a report, a dataset, a pull request. The harness grades what the agent produced and iterates, and the cycle continues until the rubric passes.

The second kind is `user.message`. It covers three situations that have no single deliverable to grade. One is a conversational session, where a person steers as the work goes. Another is an agent that answers a stream of questions or requests, where no outcome is defined per answer. The third is a run whose purpose is to change records in an outside system, for instance updating tickets, and which leaves no artifact behind.

Recurring jobs follow a different route. The developer sends no per-session kickoff at all and creates a deployment, calling `deployments.create()` with a `schedule` and `initial_events`. On each firing of the schedule, the deployment creates the session by itself.

A quarterly slide deck requested once therefore calls for `user.define_outcome`, a support chat calls for `user.message`, and a job that repeats every night calls for a deployment.